An engineering director has inherited several hundred code repositories and cannot say which team owns which. She wants to know whether any company has handed that sorting job to an AI agent instead of a spreadsheet and a month of meetings.

Anthropic's customer case study of etoro, the multi-asset social trading and investing platform, describes such a case. etoro's software architects needed 577 repositories mapped to business domains and owners. Their agent, one of more than 20 internal etoro agents built on Claude Code, took on three tasks. It produced the mapping itself. It built a verification program. Then it sent a message to each architect asking them to review the results. The people responsible for the architecture therefore reviewed the agent's work after it had done the mapping across all 577 repositories.